**Worked example: a budget increase, approved and applied**

The Change Playbook of the ad-manager skill, part of Anthropic's small-business plugin, illustrates a budget increase with a campaign named "Spring Tune-Up". An increase is appropriate when cost per result is stable or improving, frequency (average views per person) is under 3, and the campaign has 30+ days of history. Claude presents the proposal in an approval block, the fixed dollars-first format that the owner can judge without scrolling:

```
Change:      Increase daily budget on "Spring Tune-Up" from USD 60 to USD 75
Costs today: USD 1,840 a month
After:       USD 2,300 a month
Net:         +USD 460 a month. At the current USD 54 per lead that's about 8 more
             leads a month, if efficiency holds. It usually slips a little.
Reversible:  Yes, immediately
Proceed?
```

The move from USD 60 to USD 75 stays within the limit of 20-30% per step; bigger jumps reset the platform's learning and worsen results at first. Figures are in absolute dollars, since a percentage may sit beside the dollars but never replace them. Costs are converted to monthly amounts because platforms speak in daily budgets while owners think in monthly bills, and both appear when they differ meaningfully.

In CSV mode, where the skill works from an export, the block and dollars are the same and changes still come one at a time. Only the last line differs, with a click path replacing "Proceed?":

```
To make this change:
  1. Ads Manager, Campaigns tab
  2. Click "Spring Tune-Up"
  3. Edit, then Budget
  4. Change Daily Budget from USD 60.00 to USD 75.00
  5. Publish
```

Claude then offers to check back in two weeks and read the next export.